**Does the second fallback inherit the first one's changes?**

It doesn't. Suppose two entries are configured for refused Claude requests:

```json
[
  {"model": "claude-opus-5", "speed": null},
  {"model": "claude-sonnet-5-5"}
]
```

The first retry removes `speed` because the value is `null`. The second begins again from the original request, so the omitted `speed` keeps its original value. Any field given a value replaces the original, and `output_config` is treated likewise per subfield. The beta client-side refusal fallback middleware in the Claude SDKs works this way; for streaming in Ruby, Java, C# and TypeScript, just `model` and `speed` take effect.